`measurement-document[]` is the array in ASM JSON whose entries hold individual measurements. When the instrument-data-to-allotrope skill in Anthropic's Bio-Research plugin flattens ASM to CSV, its map renames each entry's fields: the sample identifier becomes `sample_id`, viable cell density splits into a value column and a unit column, and the viability value becomes `viability_percent`.

```
measurement-document[].
  sample-identifier              → sample_id
  viable-cell-density.value      → viable_cell_density
  viable-cell-density.unit       → viable_cell_density_unit
  viability.value                → viability_percent
```